Reliable pause handling has to cover the summary that safeguards blocked as well as the ordinary pause. The two report different stop reasons, `refusal` and `compaction`, so a Python branch written as `if response.stop_reason == "compaction":` lets the blocked case slip past. What both responses share is one content block. An application using `pause_after_compaction` with threshold compaction (beta, `compact_20260112` edit, Claude Messages API) detects all pauses by looking for the `compaction` block in the response content.